**Telling an added host which tunnel and images to use**

Which tunnel, which domain, and which digests of the `tunnel-gateway` and `tunnel-client` images: a Docker Compose host joining a Claude Enterprise MCP tunnel gets these answers from the first host's values. Should a tunnel stack already run on the machine from a directory called `mcp-tunnel`, a different install name is required, or its containers get replaced and its files may be overwritten. The values go into `.env`:

```bash
mkdir -p mcp-tunnel/config && cd mcp-tunnel
cat > .env <<'EOF'
TUNNEL_ID=tnl_01...
TUNNEL_DOMAIN=abc123.tunnel.anthropic.com
PROXY_IMAGE=us-docker.pkg.dev/anthropic-public-registry/images/tunnel-gateway@<gateway-digest>
TUNNEL_CLIENT_IMAGE=us-docker.pkg.dev/anthropic-public-registry/images/tunnel-client@<client-digest>
EOF
```